Nine tools appear in the Claude marketplace listing of a product that supplies Claude with an organization's components, design tokens and development standards. Three are named `list_components`, `list_packages` and `list_projects`, and one is named `search_components`. The remaining five are `get_component`, `get_component_updates`, `get_standards`, `get_style` and `get_style_tokens`. This set of tools belongs to Tseha, whose tagline is "Your coding standards, live in Claude."